An IP paralegal at a software company wonders how Claude will know who approves a copyright removal request and whether she counts as a lawyer, since she does not want to explain this every time.

The takedown skill in the ip-legal plugin of Anthropic's claude-for-legal repository reads it from the practice profile file:

```
~/.claude/plugins/config/claude-for-legal/ip-legal/CLAUDE.md
```

It loads four parts. `## IP practice profile` supplies copyright registrations, if any. Under `## Enforcement posture`, it reads the `Approval matrix → DMCA takedown (ordinary)` row. `## Outputs` gives the work-product header and role, and `## Who's using this` says whether the user is a lawyer or a non-lawyer. If the file is missing or still holds `[PLACEHOLDER]` markers, the skill stops and asks her to run `/ip-legal:cold-start-interview`, because it depends on the approval matrix and practice profile.